**Why MCP servers were allowed to hang up: SEP-1699**

The Model Context Protocol (MCP) has a transport called Streamable HTTP, over which a server can answer a client's JSON-RPC request on a stream of server-sent events (SSE). Before SEP-1699, the transport's specification did not let a server close the connection while it was still computing a result. Unless the client was the one to disconnect, the server had to keep the connection open, potentially for a long time.

Jonathan Hefner addressed this in SEP-1699, a Standards Track proposal created on 2025-10-22 and titled "Support SSE polling via server-side disconnect". Its aim was to mitigate the Streamable HTTP transport's issues with long-running connections and resumability, and it supersedes the proposal SEP-1335 in part.

The central change is the rewrite of one normative sentence. The rule had been:

> The server **SHOULD NOT** close the SSE stream before sending the JSON-RPC *response* for the received JSON-RPC *request*

SEP-1699 replaces it with:

> The server **MAY** close the connection before sending the JSON-RPC *response* if it has sent an SSE event with an event ID to the client

The permission depends on the event ID. Once the client has been sent one, the server may disconnect at will, at any point, and so avoid a long-running connection. The new sentence gives no such permission to a server that has not yet sent an ID.

SEP-1699 has Final status and is preserved as a historical record of the design as it was accepted. Protocol changes made after finalization do not appear in it, so the authoritative requirements are those in the current MCP specification and its changelog.